**Reference: Tools in the Oak National Academy Connector for Claude**

The Oak National Academy connector appears in the Claude marketplace and brings Oak's free, fully sequenced resources for England's national curriculum into conversations with Claude. It does this through tools, the named operations that the connector makes available to Claude. The marketplace listing names 24 of them. They are grouped below by their names for ease of study; the listing itself gives them as one alphabetical list.

**General tools (seven):**
- `browse-curriculum`
- `explore-topic`
- `fetch`
- `download-asset`
- `get-curriculum-model`
- `get-changelog`
- `get-changelog-latest`

**Key stage tools (five),** named for the Key Stages, the phases of the national curriculum:
- `get-key-stages`
- `get-key-stages-subject-assets`
- `get-key-stages-subject-lessons`
- `get-key-stages-subject-questions`
- `get-key-stages-subject-units`

**Programme tools (four):**
- `get-programmes`
- `get-programmes-assets`
- `get-programmes-questions`
- `get-programmes-units`

**Lesson tools (four):**
- `get-lessons-assets`
- `get-lessons-quiz`
- `get-lessons-summary`
- `get-lessons-transcript`

**Keyword and graph tools (four):**
- `get-keywords`
- `get-keyword-graph`
- `get-misconception-graph`
- `get-prior-knowledge-graph`

Several patterns help in remembering the names. Twenty of the 24 begin with `get-`; the exceptions are `browse-curriculum`, `download-asset`, `explore-topic` and `fetch`. The ending `-assets` occurs in three groups: key stages, programmes and lessons. The endings `-questions` and `-units` occur in both the key stage and programme groups. Three tool names end in `-graph`, one each for keywords, misconceptions and prior knowledge.